**Skip a slow advisor consultation but keep the agent working?**

*Claude Managed Agents, Python. The agent is waiting on its advisor and the user wants to move on.*

Target the interrupt at the advisor's thread. Each consultation runs in a platform-spawned thread named `anthropic.advisor`; put that thread's id in `session_thread_id`:

```python
client.beta.sessions.events.send(
    session.id,
    events=[{"type": "user.interrupt", "session_thread_id": advisor_thread_id}],
)
```

That abandons only the consultation. The agent gets a generic notice and its turn continues.

Leave `session_thread_id` off and the outcome is much broader. A session-level `user.interrupt` halts the whole session, every thread including the primary, and the advisor thread is terminated with no advice delivered. Use that form when you want all work stopped. The API is in beta.